When a legal team wants Claude's summaries to fit its own use case more closely, and standard prompt engineering has not been enough, it can go further by training the model on its own data. The team builds a custom dataset that matches its particular legal summarization needs and trains Claude on it, and Claude adapts to that use case as a result. This advanced way of getting better summaries is called fine-tuning, and Amazon Bedrock is currently the sole place where it is available.